**Validation loops in Agent Skills**

A validation loop is an instruction pattern for Agent Skills in which the agent checks its own work before moving on. The cycle has four parts: do the work, run a validator, fix whatever issues turn up, and repeat until validation passes. The validator can take more than one form. It may be a script, a reference checklist, or a self-check that the agent performs on what it produced.